Some data reaches an application because its code asked for it, at a moment the code chose, usually to fill a UI element or to give a conversation more context. On a Model Context Protocol (MCP) server, data handled this way is exposed as a resource. Since the app rather than Claude or the user decides on fetching and usage, resources are labeled app-controlled.